**Q: I learn best from configs that really run. Does Anthropic publish any for its Terraform provider, or only reference material?**

Both are available. The GitHub repository `anthropics/terraform-provider-anthropic` has working configurations in its `examples/` directory, at https://github.com/anthropics/terraform-provider-anthropic.

For the arguments that a given resource accepts, there are two places to look: the resource's own page on the Terraform Registry (https://registry.terraform.io/providers/anthropics/anthropic/latest/docs) and the `docs/resources/` directory in that same repository. Use those rather than Claude API request bodies, whose shapes can differ from the provider's. Since the provider is in beta and breaking changes are expected, check the resource page when you adapt an example.